**Q: I already juggle a dozen matters and hate admin. Why would the Litigation Counsel plugin in anthropics/claude-for-legal bother with a whole skill just for logging updates?**

The `matter-update` skill in the litigation-legal plugin gives its reason directly: "The portfolio only stays useful if it stays current." The portfolio is the set of matters that in-house counsel manages through the plugin, and the skill exists to keep those records up to date. It approaches that by lowering the effort of each entry. The goal it sets is to make logging an update cheap, which it describes as "two minutes of structured capture, no freeform drift." In practice the structure comes from asking for an event type, a date, a summary and any log field changes.